**Workload identity provider settings for Claude Tag**

The **Workload identity provider** value entered in the console for a Google Cloud connection in Claude Tag's federated agent access must be the provider's full resource name, because that name is the audience of Claude's token. On the Google side, the provider's issuer must be `https://identity.anthropic.com/agents`. Its attribute mapping sets `google.subject` to `assertion.sub`, and it also sets `attribute.org` to `assertion.tenant` when your attribute condition or grants rely on `attribute.org`.